The infrastructure group at an insurer asks for an exception: the company forbids a certain shell command in Claude Code, and they need it. Their administrator writes a separate configuration for that group that leaves the rule out, but the command is still refused.

In the Enterprise Admin Console, when a group's policy and the organization both set something in the Claude Code JSON, lists such as `permissions.deny` add together. A policy therefore can't remove an organization-wide deny rule, and omitting the rule from the group's policy changes nothing while the organization-wide JSON contains it.

Other settings combine differently. A single value comes from the highest-ranked policy that sets it. The `allowedMcpServers` list is treated the same way: the whole list comes from the highest-ranked policy that sets it, so that policy's list has to name every MCP server the group should have.